**The merge box asks for a review that the policy didn't require**

GitHub's branch rules can demand a review that a repository's approval policy doesn't. The symptom is a merge box that still blocks a pull request and asks for a review, even though the **Claude Approvals** check has passed. An approval submitted as a GitHub review, by a person who isn't the author, is the next step. Start by reading which rule the merge box names, since this fix applies when that rule asks for a review.